**Metrics glossary for the Supermetrics Ads & Marketing Analytics plugin**

The Claude marketplace listing for the Supermetrics Ads & Marketing Analytics plugin ties particular marketing measures to particular skills. This glossary sorts the terms by where they appear.

**ACoS and ROAS.** Advertising cost of sales and return on ad spend are reported by `amazon-ads`, next to spend and sales. That skill covers Amazon Ads through Supermetrics, across three ad types: Sponsored Products, Sponsored Brands and Sponsored Display.

**ASIN.** Amazon's product identifier is one of four breakdowns in `amazon-ads`, the others being campaign, keyword and search term. Seller Central sales are included in the skill's reporting as well.

**Frequency and CTR.** Frequency is how often people see an ad, and CTR is click-through rate. The `ad-fatigue` skill looks for ads whose frequency is climbing while CTR drops, which marks them as needing a creative refresh. It runs across Meta, TikTok, LinkedIn and other connected ad platforms, and it performs analysis only.

**Target CPA, ROAS and CPL.** Cost per acquisition, return on ad spend and cost per lead appear as goals in `business-profile`, the skill that stores a team's marketing targets and context for reuse.

**KPIs and team context.** Key performance indicators are also kept by `business-profile`. Along with them it saves monthly budgets, the type of business, the fiscal calendar, naming conventions, brand rules and what the listing calls "known context".